# Code review: a Bedrock request only half ported to Claude Platform on AWS

**Change under review.** A shell script that calls the beta Create a Message endpoint (Messages API) is moving from Amazon Bedrock to Claude Platform on AWS. The author submitted these lines:

```bash
curl https://aws-external-anthropic.$AWS_REGION.api.aws/anthropic/v1/messages \
    --aws-sigv4 "aws:amz:$AWS_REGION:bedrock-mantle" \
    --user "$AWS_ACCESS_KEY_ID:$AWS_SECRET_ACCESS_KEY" \
    -H "x-amz-security-token: $AWS_SESSION_TOKEN" \
```

The JSON body still contains `"model": "anthropic.claude-opus-5-5"`.

**Comment 1, path.** The host is right, with the AWS region inside the hostname, but `/anthropic/v1/messages` is the Bedrock path. Claude Platform on AWS uses `/v1/messages`, so the full address is `https://aws-external-anthropic.$AWS_REGION.api.aws/v1/messages`.

**Comment 2, signing.** Both platforms authenticate with AWS SigV4 request signing, and the last segment of the `--aws-sigv4` string is the service name. `bedrock-mantle` belongs to Amazon Bedrock. For Claude Platform on AWS the service name matches the host, `aws-external-anthropic`.

**Comment 3, model ID.** The `anthropic.` prefix is the Bedrock form. On Claude Platform on AWS the body should read `"model": "claude-opus-5-5"`.

**Comment 4, credentials.** No change is needed here. The `--user` option with the access key ID and secret access key, and the `x-amz-security-token` header with the session token, are what Anthropic's sample request for Claude Platform on AWS sends.

**Suggested replacement for the URL and signing lines:**

```bash
curl https://aws-external-anthropic.$AWS_REGION.api.aws/v1/messages \
    --aws-sigv4 "aws:amz:$AWS_REGION:aws-external-anthropic" \
    --user "$AWS_ACCESS_KEY_ID:$AWS_SECRET_ACCESS_KEY" \
    -H "x-amz-security-token: $AWS_SESSION_TOKEN" \
```